Having a GitHub account linked to your Claude account isn't enough for a pull request ultrareview in Claude Code, because that account must also be able to read the PR's repository. Access is typically missing when the repository's owner doesn't have the Claude GitHub app installed, when the app wasn't granted that repository, or when the linked account is a different one. For private repos, web-connected accounts need the app. Claude Code reports the problem as `Your connected GitHub account can't see <owner>/<repo>`.